**Q: Quick sanity check. For a model with no thinking support at all, the Claude Models API still reports `disabled` as true?**

Yes, `disabled` is true on a model that does not support thinking. The key belongs to the `ThinkingTypes` object in the Claude Models API and says whether a model accepts thinking with type 'disabled', meaning thinking turned off. It is false exactly when a request that sends 'disabled' gets a 400 from that model.

One caution applies when the key is true: a request that sends 'disabled' can still be rejected for another reason. An example is an effort level that the model does not allow with thinking off.